# Credential lookup when code passes nothing

The Anthropic Python SDK v2 and TypeScript SDK v1, both built for Claude API version `2026-10-21`, settle on one credential. When the program passes one, that credential is final, and the client searches neither the environment nor the disk for another. When the program passes none, the client walks this list and stops at the first entry that is set:

1. `ANTHROPIC_API_KEY`
2. `ANTHROPIC_AUTH_TOKEN`
3. the profile that `ANTHROPIC_PROFILE` names
4. the workload identity federation variables
5. the active profile on disk, meaning the one the `active_config` file names, otherwise `default`

## The first two entries

With both variables set, the key wins and the client logs a warning once. This matters to programs that used to remove `X-Api-Key` from a request so that only an authentication token went out. Such code should be deleted rather than pointed at `Authorization`, since the token lives in that header. The program then has to make sure that the client's one credential is the token.

## The last two entries

Federation now outranks the active profile, which is a change in both languages. Python v1 preferred the active profile when `ANTHROPIC_CONFIG_DIR` was set or an `active_config` file existed. Setting `ANTHROPIC_PROFILE` keeps that profile in use under v2, because a named profile is checked before federation. TypeScript v0 also placed the active profile ahead of the federation variables.

## A profile name that does not exist

TypeScript v0 skipped an `ANTHROPIC_PROFILE` that named a missing profile. In v1 the first request throws an `AnthropicError`. Calling `loadConfig()` with no argument follows the same order and throws the same error.